**What order should I build and test an MCP server in?**

*First Model Context Protocol (MCP) server for me. Should I hook it up to Claude Desktop right away and debug there, or is there a better sequence?*

Work in two stages, and save the real client for the second.

During **initial development**, use the MCP Inspector, an interactive testing UI that connects to stdio or Streamable HTTP servers, for basic testing. Implement the core functionality, and add logging points as you go.

Then move on to **integration testing**. Run the server in the MCP client you're targeting, which in your case is Claude Desktop. Monitor the logs while it runs, and check how errors are handled. The logging points from the first stage give you something to watch in the second.